**PDF support in the Claude API**

PDF support is the capability of the Claude API that lets Claude read and analyze a PDF file directly. A developer includes the PDF in a request along with an instruction, and Claude works from the file's contents to answer. This makes Claude a useful tool for document processing. As an example, a Wikipedia article about Earth saved as `earth.pdf` can be sent with the request "Summarize the document in one sentence", and Claude returns a one-sentence summary of the article.